Five developers at a ticketing company each keep private notes for their coding agent. One copy says to use the old test command, another has the new one, and a third was pasted into chat months ago. The agent's output differs depending on whose laptop it runs on.

The fix in Claude Code is a single shared CLAUDE.md, the file of conventions, commands, architecture and common mistakes that Claude reads at the start of every session. It should be checked into Git at the repo root. That placement does two things: the whole team shares one version, and changes are reviewed like code. The five developers merge their notes into one file and commit it at the root. When the test command changes again, someone edits CLAUDE.md in a pull request that teammates review, and everyone picks up the same correction.